Before planning a Claude Code plugin for his research group, a postdoc named Idris asks which services could let his colleagues sign in through a browser, so that nobody has to handle tokens by hand.

The authentication reference in the plugin-dev toolkit's mcp-integration skill gives a short list of known OAuth-enabled MCP (Model Context Protocol) servers: GitHub (when available), Google services (when available), and custom OAuth servers. OAuth is the method in which the user authorizes access in a browser, and Claude Code handles that flow automatically for SSE and HTTP servers.

The qualifier on the first two entries matters. The reference lists GitHub and Google services only "when available", so Idris should not treat either as guaranteed. The third entry, custom OAuth servers, carries no such qualifier, and it would cover an OAuth server that his own group runs.